Suppose a developer discusses a bug with Claude in Claude Code on one git branch and then checks out another. The earlier discussion is still part of the conversation history, untouched. What has changed is the set of files visible to Claude, which now come from the newly checked-out branch, since Claude Code exposes whatever the current branch contains.